**Worked example: watching the message list grow (Anthropic API, Python)**

The Anthropic API remembers nothing between requests, so this example traces the list that a Python program builds to carry a conversation with Claude. Two small functions do the bookkeeping, each appending a role-tagged dictionary:

```python
def add_user_message(messages, text):
    user_message = {"role": "user", "content": text}
    messages.append(user_message)

def add_assistant_message(messages, text):
    assistant_message = {"role": "assistant", "content": text}
    messages.append(assistant_message)
```

Every dictionary has a `role` and a `content` key. The role is `user` for what the person wrote and `assistant` for what Claude answered earlier.

**Stage 1: the opening message.** The program adds "Define quantum computing in one sentence" and sends the one-entry list to Claude.

```python
[{"role": "user", "content": "Define quantum computing in one sentence"}]
```

**Stage 2: the reply is recorded.** Claude's text, held in a variable called `answer`, joins the list through `add_assistant_message`. The list now has two entries.

**Stage 3: the follow-up.** A call to `add_user_message` appends "Write another sentence" as a second user message, bringing the count to three.

**Stage 4: the whole history is sent.** The `messages` parameter of the follow-up request contains this:

```python
[
    {"role": "user", "content": "Define quantum computing in one sentence"},
    {"role": "assistant", "content": answer},
    {"role": "user", "content": "Write another sentence"},
]
```

The original question, Claude's reply and the new message all travel together in a single request. These four stages are the general flow of a multi-turn conversation: send, record the response, add the follow-up, and send the entire history.